**`claude-opus-5-6` in a minimal Python call**

`claude-opus-5-6` selects Claude Opus 5.6 on Claude Models on Google Cloud (Anthropic managed). Paired with `max_tokens` and a single user message, it forms a complete request through the beta Python client:

```python
from anthropic import AnthropicGoogleCloud

message = AnthropicGoogleCloud().messages.create(
    model="claude-opus-5-6",
    max_tokens=1024,
    messages=[{"role": "user", "content": "Hello, Claude"}],
)
print(message)
```

Anyone with a zero data retention (ZDR) arrangement should verify that it applies to Claude Opus 5.6 ahead of this call.